**When only the wait is the problem**

An application may be happy with what Claude says and unhappy only with how long the writing takes. Changing the thinking settings, which govern Claude's reasoning before an answer, is not the fitting tool for that goal, since the aim is to keep the response itself the same. Claude Platform offers a separate feature for having the same response written sooner, and its name is fast mode.